**Which Claude model did Lazy AI build into its platform, and what did it use it for?**

Lazy AI, a platform for building web apps through conversational prompts, integrated Claude 3.5 Sonnet for coding tasks. Anthropic's case study on Lazy AI lists three things the integration allowed the company to do. First, the platform could generate full-stack web apps from user prompts. Second, it could automate cloud deployment processes. Third, it could improve code quality and reduce errors. Claude 3.5 Sonnet therefore supported Lazy AI in generating the application and also in automating its deployment to the cloud.